`mcp.NewBetaTools()` is the Go form of the Anthropic SDK's client-side MCP helpers, which take the tools of a Model Context Protocol (MCP) server and produce the runnable tools a Claude Managed Agents (beta) self-hosted worker accepts. TypeScript offers `mcpTools()` for the same conversion, and Python offers `async_mcp_tool()`:

```python
from anthropic.lib.tools.mcp import async_mcp_tool
```

None of these helpers stands alone. An MCP SDK has to be installed alongside the Anthropic SDK in whichever language you use.